**`packages/api/.claude/settings.json` as committed per-area settings**

This Claude Code file, committed to the repository, gives every developer in `packages/api/` identical sparse paths, sibling access, and exclusions. `worktree.sparsePaths` limits which directories are checked out when Claude creates a worktree, `additionalDirectories` grants access to `../shared`, and the `deny` rules block reads of build output.

```json
{
  "worktree": {
    "sparsePaths": [".claude", "packages/api", "packages/shared"],
    "symlinkDirectories": ["node_modules"]
  },
  "permissions": {
    "additionalDirectories": ["../shared"],
    "deny": ["Read(./**/dist/**/*)", "Read(./**/build/**/*)"]
  }
}
```